**As I understood it, an agent's MCP servers are fixed by its saved definition, so a different server means a new agent. Is that still the case?**

There's a per-session route. In Claude Managed Agents (beta), agent configuration overrides passed at session creation can replace the MCP servers of the agent that the session runs. The replacement also reaches that agent's `self` copies, which are the copies of itself that it can hand work to when a `predefined_agents` list contains this entry:

```json
{ "type": "self" }
```

Agents that you reference by ID are unaffected by the overrides and keep the MCP servers in their own definitions. Remember that authentication comes from the session's `vault_ids`, so include a vault credential for the replacement server.